Anthropic's commercial data retention policy describes how long Anthropic stores an organization's data when the organization uses a commercial product, such as Claude for Work or the Anthropic API. It does not set the rules for Anthropic's consumer products. Claude Free, Claude Pro and Claude Max are consumer products, and so is Claude Code when an account on one of those plans uses it. A separate article in the Anthropic Privacy Center covers those consumer products.